**Got a snippet for finding unfinished server tool calls in a Claude API response?**

When Claude calls a server tool (run by Anthropic) together with a client tool (run by you), the response stops with `stop_reason: "tool_use"` and nothing labels the server call as waiting. You work it out by matching IDs. In Python, over the parsed JSON response:

```python
def waiting_server_calls(response):
    blocks = response["content"]
    answered = {b["tool_use_id"] for b in blocks if "tool_use_id" in b}
    return [
        b for b in blocks
        if b["type"] == "server_tool_use" and b["id"] not in answered
    ]
```

Whatever this returns is incomplete. A `server_tool_use` block whose result block, such as `web_search_tool_result`, sits in that same response is done, and you can leave it alone.